**Q: My build step in the code-modernization plugin already ran tests. I take it I should still run `modernize-verify` afterwards, ideally in a new session?**

Yes, that is how it is meant to be used. The `modernize-verify` command of the code-modernization plugin for Claude Code is designed to run after `transform`, `uplift` or `reimagine`, and in a fresh session if you can start one. The command treats whatever the build left behind as a claim, and its job is to re-run that claim independently before giving each module a verdict of PROVEN, PARTLY PROVEN or NOT PROVEN. Tests that passed during the build therefore do not settle the question. They are run again from clean.